A robotics student wants her C++ program to be handed each video frame from a Zoom session as it arrives, and to be told when the camera turns on or off.

In the Zoom Video SDK for Windows, a delegate class does this job. The `video-sdk/windows` skill in the partner-built Zoom plugin (anthropics/knowledge-work-plugins) shows a class that implements `IZoomVideoSDKRawDataPipeDelegate` and overrides two methods. `onRawDataFrameReceived(YUVRawDataI420* data)` handles each raw YUV420 frame, and `onRawDataStatusChanged(RawDataStatus status)` handles video turning on or off.

```cpp
class VideoRenderer : public IZoomVideoSDKRawDataPipeDelegate {
public:
    void onRawDataFrameReceived(YUVRawDataI420* data) override {
        int width = data->GetStreamWidth();
        int height = data->GetStreamHeight();
    }

    void onRawDataStatusChanged(RawDataStatus status) override {
        // Handle video on/off
    }
};
```

She then passes an instance of the class when subscribing to a user's video pipe. The skill warns that SDK callbacks run on SDK threads and that heavy operations should stay out of them.